**Forced `tool_choice` and the advisor tool**

Forced `tool_choice` makes a model call a tool, and eight Claude API executor models reject it: `claude-fable-5-2`, `claude-mythos-5-2`, `claude-fable-5-1`, `claude-mythos-5-1`, `claude-opus-5-6`, `claude-sonnet-5-6`, `claude-opus-5-5` and `claude-sonnet-5-5`. The executor is the request's top-level `model` in the beta advisor tool, which lets it consult a second model for strategic guidance. On these eight, a consultation cannot be forced. Nudge the advisor call from the prompt instead, for instance by asking the executor to consult the advisor before it plans its work.